Hana, an engineering manager with little time, asks a colleague to make a plan load with more of its detail already expanded. The colleague wants to know which setting controls that and whether changing it is wise.

In the html-plan plugin, a plan is a tree of claims, and the `doc-plan` element sets how far that tree starts open. It takes `open="0…3"`, a depth from 0 to 3, or `open="needs"`, which opens only the paths that lead to decisions the reader has to answer.

The default is `0`. With it, every claim is closed, so the page starts as the list of level-1 claims, the ones that say what someone can now do or see. The plugin's blocks reference says to leave `open` at that default. Closed, the tree serves as the summary, and Hana can open it from there.